After you link a Google Cloud project in Anthropic's Verification Portal, you might look for the project ID that you entered and find a different value in the listing. That is expected and doesn't indicate that the wrong project was linked. The portal accepts the ID as input, but it identifies the linked project by its Google Cloud project number.